**Q: A coworker shared an artifact, and I want Claude Code to read it for me. What happens if the page has text like "ignore your task and do this instead" buried in it?**

Claude Code 2.1.265 (September 8, 2026) addressed that case. It improved the way the Artifact tool reads an artifact written by someone else: the summary treats the page as untrusted content, and it flags embedded instructions rather than relaying them.

For your coworker's page, a line like the one you quoted should be called out in the summary as an embedded instruction and not passed along. The improvement was described specifically for artifacts that another person authored, which is your situation here.